Request, run the tools, append the results, repeat: many agents on the Claude API are built from this cycle around `POST /v1/messages` (in the CLI, `ant messages create`; in Python, `client.messages.create()`). A developer who no longer wants to maintain that cycle can give most of it to managed infrastructure. The product that does this is Claude Managed Agents. It is in beta, and its beta header is `managed-agents-2026-04-01`.